Sending raw bytes through the client's HTTP methods and testing the type of a message stream are both habits that need a second look under `anthropic` Python SDK 1.x. For the first, a project coming from 0.x inspects `client.get` / `post` / `put` / `patch` / `delete` calls where `body=` receives `bytes` (`b"..."`, `.encode()`, a bytes variable). For the second, it inspects `isinstance(` checks that name `Stream` or `AsyncStream`.